Where does an admin edit the Bundle used for an organization's on-call setup? The answer is claude.ai, because the Claude Tag API (a beta open only to Claude Enterprise organizations) rejects change requests for that Bundle, including ones with no effect. A caller that tries receives status `400` and the message `bundle_id: the on-call bundle is edited in claude.ai`. In `error.details.error_code`, the value is `bundle_on_call`.